**Q: Get Slack Channel shows `enabled` as `null`. That means Claude is off in that channel, right?**

Not necessarily. In the Claude Tag API (beta, Claude Enterprise only), Get Slack Channel takes the `slch_` ID that a lookup gave you. If you omit `include_inherited`, the response contains stored values, and a setting that the channel inherits appears as `null` in the JSON. Claude can be on through an inherited setting while the stored value stays `null`.

To learn whether Claude is on, read what applies in the channel instead of relying on stored values. The parameter is spelled `includeInherited` in the Java and PHP SDKs and `IncludeInherited` in the C# and Go SDKs.